While auditing Claude Tag settings for a nonprofit, Ben requested each Slack workspace's applied values. For the reply mode, the origin came back as `default`, and he suspected that a value someone had saved was lost.

The result follows the rule for `reply_mode` in `sources`, the object that names where each setting comes from. In the Claude API's beta Claude Tag objects, the source for `reply_mode` is the channel when the channel stores a mode. When the request to `GET /v1/organizations/claude_tag/slack_workspaces` has `include_inherited=true` and no mode is stored, `sources` contains:

```json
"reply_mode": {
  "type": "default"
}
```

The `default` type means that no settings level sets a value and the built-in default applies. It differs from `slack_default`, which denotes the organization's Slack defaults.